To report what an attacker could do once a patch is in place, a reviewer in the Claude Security plugin for Claude Code closes its reply with a numbered list and a total. Only concrete attack paths are listed, one per line, and routes that turned out to be closed are left off because they do not count as paths. A line takes the shape `1 | <kind> | <the request and the code it reaches>`, where `<kind>` is a one-word category, and the final line is `PATHS: <how many>`. The plugin's patch review brief, `patch-review-brief.md`, prescribes this ending.